**Q: I add `cache_control` to every tool loop out of habit. Is it still useful when a script is the one paging through results?**

In the paginated-tool demo of the November 2026 Claude latency cookbook, it wasn't used for that case. The direct-call version, where the model requests each page itself, sent prompt caching with each Claude API request as `cache_control={"type": "ephemeral"}`. There, every page lands in the conversation and the prompt keeps growing.

The version using programmatic tool calling, where the model writes a script that makes the calls from a code execution container, omitted the parameter. The pages went to the script rather than into the prompt, so the prompt didn't grow and there was nothing to cache. That reasoning was specific to this demo's setup.